# Migration Note: Moving Request Restoration from `param.Override` to `param.SetJSON`

Go services that rebuild Claude API parameters from raw JSON with `param.Override[T](any)` can switch to a better-suited helper in the Anthropic Go SDK. `param.SetJSON` has existed since SDK v1.20.0 and is preferred for this job: there is no type parameter to spell out, and a reader sees at once that a round trip is intended.

**Before starting,** confirm that the SDK is v1.20.0 or later, and import `github.com/anthropics/anthropic-sdk-go/v2/packages/param`.

**Whole requests.** Here `b` holds JSON from a database, middleware or a previous request. Decode it so the code can read the fields, then attach the bytes.

```go
var params anthropic.MessageNewParams
if err := params.UnmarshalJSON(b); err != nil {
	panic(err)
}
param.SetJSON(b, &params)
```

From this point `json.Marshal(params)` produces the stored JSON, and nothing is lost to decoding.

**Union values.** A union holds one of several variants. When the value being rebuilt is itself a union, such as one `ToolUnionParam` or one `MessageParam`, omit the decode. If `UnmarshalJSON` fills a variant, the SDK sends that variant and the raw JSON is ignored.

```go
var tool anthropic.ToolUnionParam
param.SetJSON(b, &tool)
```

**Calls to leave alone.** `param.Override` remains the tool for sending a custom value in place of a struct. With the illustrative type `FooParams`, this line sends the number 12 where an object would appear:

```go
custom := param.Override[anthropic.FooParams](12)
```

Code that needs to add or alter individual body keys belongs with neither helper. It should use the request struct's `SetExtraFields` method, and only with trusted data.